**`httpx.Auth` and `event_hooks` in the 1.x upgrade**

`httpx.Auth` flows and `event_hooks` callables are pieces of a project's own middleware attached to the HTTP client that the `anthropic` Python SDK uses. In 1.x they re-base onto `httpx2`, the fork that replaced `httpx` in the SDK: the auth flow comes from `httpx2`, and the type annotations on the hook functions name `httpx2` types. Switching just the outermost object given to `Anthropic(...)` leaves these behind.

```python
import httpx2

def log_response(response: httpx2.Response) -> None:
    ...
```